A brewery's batch-tracking agent on Claude Fable 5.1 reads fermentation logs through tools. Before each request, its housekeeping code blanks log output from earlier turns and sorts the arguments of earlier calls into a tidy order. Both steps look like cleanup, but preserved thinking counts them as edits.

On the Claude API, each thinking block carries a signature, and a replayed block is checked against the conversation that came before it. Old tool traffic belongs to that conversation. Trimming or clearing a `tool_result` that was already sent is diagnosed as `tool_results_rewritten`. Re-encoding or normalizing an earlier `tool_use.input` is diagnosed as `tool_use_rewritten`. Both have the kind `blocks_modified`.

The brewery should bound log output before it first goes out, leave later clearing to server-side context editing (`clear_tool_uses_20250919`, beta `context-management-2025-06-27`), and echo every `tool_use.input` as received.